A university teaching assistant is stuck on an exercise and wants to check her attempt against a worked solution. She finds the solutions, then hesitates, because they are laid out for a different way of calling Claude than the Bedrock setup her class uses.

She has the right document. The Bedrock Edition of Anthropic's Prompt Engineering Interactive Tutorial links to an answer key kept in a Google Sheets spreadsheet:

`https://docs.google.com/spreadsheets/d/1jIxjzUWG-6xBVIa2ay6yDpLyeuOh_hR_ZB75a47KX_E/edit?usp=sharing`

The Bedrock Edition's README addresses the mismatch directly: "While this answer key is structured for 1P API requests, the solutions are the same." The README in the parent `prompt_engineering_interactive_tutorial` folder links to this same spreadsheet. The teaching assistant can therefore compare her work with the spreadsheet's solutions, even though its format follows 1P API requests and she is working through Bedrock.